**We've already set up projects and connectors in Claude Enterprise. Will we have to rebuild all that when chat and Cowork merge?**

You won't. When Anthropic made the unified Claude experience generally available for Claude Enterprise plans on October 23, 2026, bringing chat and Claude Cowork together as one Claude, it said that existing material carries over. Five kinds of things come across to the new experience: chats, projects, connectors, skills, and plugins. Your team's past conversations and project setups, along with the connectors, skills, and plugins it already uses, move into the unified experience.